To upgrade a legacy payroll program's test suite, a consultancy built an agent that reads a file, edits it, runs the tests and repeats. A job can take dozens of steps, and each one resends the project overview and all the earlier steps, so runs are slow and expensive.

Claude prompt caching targets this pattern by letting the API resume from an already processed prefix. Agentic tool use benefits because multiple tool calls and iterative code changes typically need a new API call per step. Coding assistants improve auto-complete and code base Q&A by keeping relevant sections, or a summarized version of the code base, in the prompt. Conversational agents see lower cost and latency in extended chats, especially with long instructions or uploaded documents.

On the Messages API, the consultancy opts in with `cache_control`. On Managed Agents, caching is always on.